**Q: Two Opus versions in our Claude apps gateway `models` block. Which one do people get, and does order matter?**

Developers get the newest Opus that you list by its built-in ID, counting from Opus 4.7 on. Order does matter: put newer versions first, because Claude Code can otherwise skip them. Sonnet follows the same rules from Sonnet 4.6 on. Starting on the newest Opus offered applies from Claude Code v2.1.352.

This `gateway.yaml` ordering places Opus 5.6 (which needs v2.1.354 or later on the gateway server) above Opus 4.8:

```yaml
models:
  - id: claude-opus-5-6
    upstream_model:
      bedrock: us.anthropic.claude-opus-5-6
  - id: claude-opus-4-8
    upstream_model:
      bedrock: us.anthropic.claude-opus-4-8
```

The list isn't the only influence. A default model, a policy, or an upstream's own `models` list can also change which model developers end up on.